**New to this SDK: how do I print member, course and status for each Academy enrollment?**

*Python, one line per record. I'm unsure which attributes are nested.*

The member and the status are nested objects, while the course ID and update time sit on the Claude Academy enrollment itself:

```python
client = anthropic.Anthropic()
enrollments = client.organization.academy.enrollments.list(
    order_by="updated_at", order="asc", limit=1000
)

for enrollment in enrollments:
    if enrollment.actor.type == "user_actor":
        print(
            enrollment.actor.user_id,
            enrollment.course_id,
            enrollment.status.type,
            enrollment.updated_at.isoformat(),
        )
```

Keep the `if` line. Anthropic can add other types of actor, so confirm that `actor.type` is `user_actor` before touching actor fields such as `user_id`. This Admin API call takes an Enterprise Admin API key with `read:academy` and is open to Claude Enterprise organizations, excluding those with HIPAA readiness enabled.